`BetaBrowserJavaScriptExecInput` is the input object for the `javascript_exec` action in the Claude API's beta browser toolset. Its `text` field is a string containing the JavaScript to execute in the page context. A second field, `tab_id`, is optional and accepts a string or null; when it is left out, the action works on the active tab.

```json
{
  "text": "typeof window",
  "tab_id": null
}
```